A cloud administrator named Grace is onboarding six contractors who will run Claude Code against the company's Google Cloud project. She needs to know what access to grant so that their requests reach Claude models.

For Claude Code on Google Cloud's Agent Platform (formerly Vertex AI), the IAM role to assign is `roles/aiplatform.user`. It contains the permission that Claude Code requires, `aiplatform.endpoints.predict`. That single permission is needed for two things: invoking a model and counting tokens.

If Grace wants the contractors to hold tighter access than the role gives, she can create a custom IAM role containing only `aiplatform.endpoints.predict` and assign that in its place.